A backend developer has a list of vulnerabilities from an AI scan of his service. He would like to fix them right away, and he assumes the model that found the flaws will also sit beside him while he patches.

That assumption is wrong for Claude Security, Anthropic's tool that scans codebases with Claude Mythos 5 and suggests fixes. After a scan, he can open Claude Code on the web to implement a fix. Interactive patching there uses the models his organization has access to in Claude Code, and the Mythos scan itself does not extend Mythos access to other surfaces.

A second rule affects his schedule. Every patch must be reviewed and approved by a human before it can be implemented, so he has to plan time for that review. Anthropic set out these conditions on August 21, 2026.